**Captured traffic that has to be measured on its current model**

Some recorded requests can't be converted to replay on Claude Fable 5.2. When counting how often they fail the preserved-thinking check (the match between replayed `thinking` blocks and the conversation that produced them), keep them on the model they use today if it runs that check. Two request features cause this, each yielding a 400 on Claude Fable 5.2: an advisor that is neither `claude-fable-5-2` nor `claude-mythos-5-2`, and, outside Amazon Bedrock, a `computer_20251124` tool.